**Q: I start Claude Code from a third-party app and get the warning `sent a non-Boolean disableAllHooks`. Did I break something in my settings?**

The problem is in the app that launched Claude Code. That app sent the `disableAllHooks` setting in the wrong form, so the fix belongs to its developer. Ask them to send the value as a real Boolean, `true` or `false`, with no quotes around it:

```
Wrong:   "disableAllHooks": "true"
Correct: "disableAllHooks": true
```

The same mistake can show up as `Not a Boolean, but it can still turn off hooks and block command-sourced plugins`. As that wording says, the malformed value isn't harmless: it can still switch off hooks and block plugins that are sourced from a command.